Tools in a local Code session that failed to reach GitHub behind a firewall after Claude Desktop v6.28899.2, released 2026-11-19, might have been bypassing the proxy. In third-party (3P) deployments other than those on the Claude API, a `DIRECT` answer for a GitHub host now let tools connect without it. The fix was to make the script return the proxy for that host. The scripts concerned were system PAC files and the one named by `egressProxyPacUrl`.